The form of your schema decides which method to call for structured outputs in the Claude Go SDK. A Go struct used as the description of Claude's JSON reply relies on a beta feature, so that request belongs on `client.Beta.Messages.New`. Writing the structure out as a raw JSON schema avoids the beta dependency, and such a request can be made with the stable `client.Messages.New`.